Lena runs the team that owns a company's document server, and colleagues keep asking her to add their favorite templates to it: a birthday poem generator, an untested draft someone wrote over lunch, a half-finished summarizer. She needs a standard for deciding what goes in.

Her server is an MCP (Model Context Protocol) server, and the templates would be MCP prompts, meaning sets of user and assistant messages that clients can request. Prompts defined in an MCP server should be high quality, well-tested, and relevant to the overall purpose of the server. By that measure, a tested prompt that rewrites a document in Markdown belongs on a document server, the birthday poem generator does not, and the lunchtime draft needs to be evaluated before it is defined with `@mcp.prompt`.